Students using a physics homework site see only a spinner while Claude works on a hard problem. The developer wants to show an outline of the reasoning first and the solution afterward.

The Claude API can stream thinking summaries, which are condensed accounts of Claude's reasoning. The developer streams the request with `display` set to `"summarized"` in `thinking`. The page picks blocks by `type`, showing the summary from `thinking` blocks as it arrives and then the answer from `text` blocks.

Timing depends on the model. On Claude Opus 5.6 and Claude Sonnet 5.6, each summary arrives after the reasoning ends, and no request setting changes that. To show what Claude is working on, the site can request thinking titles in place of summaries. That beta uses `display` set to `"titles"` with `thinking-display-titles-2026-12-01`, works only on streaming requests, and doesn't give every block a title.